**Q: How can I check where Claude's restaurant and museum picks came from?**

Ask Claude to cite its sources when it builds your travel itinerary. One instruction that does this is: "Include sources for your recommendations—which blogs, reviews, or websites you're pulling from." Having the sources listed helps in two ways. You can verify a recommendation yourself by looking at the blog, review or website behind it, and you can return to those same sources later when you want more details about a place on your itinerary.